`dv360-budget-pacing` belongs to Display & Video 360 Skills - Automations.app, a plugin in the Claude marketplace offering 12 AI agent skills for Google Display & Video 360 (DV360). The listing describes it as a diagnostic skill: it diagnoses budget pacing for DV360 insertion orders and line items. To do so, the skill uses a flight-aware spend forecast.